**List of pre-run errors for JSON output schemas?**

*Writing our error-mapping table for Claude structured outputs. Which statuses can come from the schema compile step, before the model does anything? We call several platforms.*

Two errors can arrive before Claude runs on a request that has a JSON output schema:

- **429 `rate_limit_error`**, with error code `schema_compilation_rate_limit_exceeded`: your organization has used up its share of compile time.
- **529 `overloaded_error`**: the API is busy compiling schemas.

Your table needs a platform column. On Amazon Bedrock and on Claude Models on Google Cloud (Google managed), running out of compile time returns a 529 error instead of the 429. Retrying later is the response to both errors.